During harvest, a vineyard's agent reconciles picking tallies against tank volumes. The developer's monitoring is a script that checks every few minutes whether anything is still running, and it treats a quiet session as a finished one.

Webhooks are the recommended way to monitor sessions in Claude Managed Agents (beta). Set up an alert for three events: a session goes idle, a session reaches its `budget` (its spending cap), and a session terminates.

The idle alert comes with a follow-up step, which is to check why the session went idle. That check replaces the script's assumption that silence means success.

For a record of each harvest night, store the events worth keeping in the vineyard's own logs. Delete the sessions that are no longer needed, since their transcripts persist until you do.